While planning a tutoring app, a freelance programmer hears that a tool can be fully described to Claude in the middle of a conversation. Before designing around it, she wants two answers: how settled the feature is, and what she has to send in order to use it.

As announced on September 22, 2026, carrying a tool's full definition in a mid-conversation system message is in beta on the Claude API. It is used with this header:

```
inline-tools-2026-09-15
```

The date in the header's name, 2026-09-15, differs from the announcement date, so she copies the name exactly. With the header in place, a `tool_addition` block in a system message partway through the conversation can hold the definition. That lets her add a tool or change its schema without invalidating the prompt cache.